**A project filter written before an upgrade**

A saved cost query names a single project, and that classic project (one that bundles chats) has since been upgraded. The old ID still exists, but the upgrade created a project with a separate ID, and usage and cost reports can show the project under either. In Claude Platform's beta Usage and Cost Analytics API (header `analytics-usage-cost-2026-08-24`), the filter should carry both the `claude_proj_` ID and the new `chan_` ID:

```
claude_project_ids[]=claude_proj_...
claude_project_ids[]=chan_...
```